An executive dinner is coming up with too many empty seats, and the event owner wonders whether better internal communication with sellers could fill them. Anthropic field marketer Adam Ward reported one such result in his August 24, 2026 article. His weekly sales digest, built with Claude Code, had recently doubled registrations for an executive dinner in a week. Ward attributed the jump purely to the right reps having the right event in front of them on Monday morning. The digest is a Slack direct message sent to account executives each Monday and composed from each recipient's own account list, including the field events relevant to those accounts. Both the figure and the explanation are Ward's own, offered as his evidence that the digest is working.